A logistics company runs a warehouse dashboard in C# and a route-planning service in Rust. Both teams want Claude to call their own functions over several turns, and they hope to share one design in which the SDK runs the call-and-respond cycle for them.

Only the dashboard team can work that way. The tool runner, the Claude SDK helper that calls the API, executes tool functions and returns their results until Claude stops calling tools, is available in beta in seven SDKs: Python, TypeScript, Java, Go, Ruby, PHP and C#. Rust is outside that list. The C# dashboard can hand its tools to the runner, while the Rust service uses a manual agentic loop: its own code calls the Messages API, runs each requested tool, sends back a `tool_result` for each call, and repeats until Claude stops requesting tools.